An automation engineer named Yuki has a job that grants Workspace access to contractors. One run fails with HTTP 403, and her alert says only "forbidden", which leaves the on-call person guessing.

The job uses the Claude API's Create Workspace Member endpoint, a beta organization endpoint called with `POST /v1/organizations/workspaces/{workspace_id}/members`. This endpoint can fail with the error code `sandbox_egress_restricted`, and that code is returned with HTTP status 403. To see whether it is the cause, Yuki reads the response body and looks at the value of `error.details.error_code`.

The check matters because any API method, this one included, can also return the general HTTP errors. She updates the alert to include the status and the code together, so a failure of this kind now reads "403 `sandbox_egress_restricted`" and is easy to tell apart from other failed requests.